**With structured outputs on the Claude API, can the schema step itself fail even when my JSON schema hasn't changed? What would I see?**

Yes. The API compiles JSON output schemas, and that compilation can be refused in two ways.

The first is a 429 with the error code `schema_compilation_rate_limit_exceeded`. Your organization has used up its share of the time available for compiling JSON output schemas. Retry later, or cut down the number of different schemas you send.

The second is a 529, which can mean that the API can't compile your schema right now. The remedy there is to retry later.

Both statuses have other causes as well: a 429 can be a rate limit or spend cap, and a 529 can be general overload. On a 429, the error code identifies the schema case.